**Our pipeline and our admins both touch the same Claude Enterprise plugin. Once the pipeline picks a version via the Plugins API, who controls what members get?**

The pipeline's choice holds at first. Every successful `POST /v1/organizations/plugins/{plugin_id}` pins the organization-owned plugin to the version you sent, and it sets that pin through the API. While the pin is in that state, a save in claude.ai does not move the served version, which is the version members receive.

Either of two events ends that state:

1. Someone chooses a version in claude.ai.
2. A publish into the plugin goes through.

Neither event unpins the plugin. It remains pinned in both cases, and unpinning is not possible in claude.ai or through the API. Tell your admins about this before the pipeline makes its first served-version change.